**`first_id` or `last_id`: which goes into the next request?**

*Paging Compliance API List chats for Claude Enterprise. I'd also like tomorrow's run to skip what today's already covered.*

Use `last_id`, and send it as `after_id`. The list is sorted ascending on the `order_by` field, so the oldest chats arrive first, and `id` settles any ties. Each request with `after_id` set to the previous `last_id` steps toward newer chats.

The same move handles tomorrow. With `order_by=updated_at`, store the `last_id` of the final page when today's run ends, then supply it as `after_id` when the next run starts. That makes the export incremental. Older chats can reappear past the saved cursor after certain changes, such as a new message, so key your processing on chat `id`.